A user's approval stands between a suggested capture form or capture point and its going live. Suggestions of this kind are placed in Pocket Capture as drafts for review, and the listing in the Claude marketplace states that "nothing goes live until you say so." The connector that makes these proposals, and that by its listing's account never creates anything by itself, is Mojo — Pocket Capture.